**Reply to an IT ticket: "Need a DNS record and landing page to publish our app"**

Hi Priya,

I'm closing both requests, because our Linked billing app on Claude Platform can be published without either one.

The steps you copied describe the standard route, where the publisher proves the domain of the app's homepage with a DNS record and then waits for Anthropic's review. Which route applies depends on how the organization that owns the app pays for API usage. Finance confirmed that Anthropic invoices us and that we purchase no prepaid credits. That arrangement is called invoiced billing, and apps owned by such organizations aren't reviewed.

Here is what that means for each item in your ticket:

- **DNS record:** not needed. We have no domain to prove.
- **Landing page:** not needed for publishing. The app can go live with no homepage.
- **Moving the redirect URI off `auth.example.com`:** not needed. The rule that ties redirect URIs to the app's domain doesn't apply to us.

Your ticket left out the one item that does block us. Client authentication has to be set up before the app is published, and invoicing doesn't waive that. Please finish it first.

After that, someone with the Admin role opens the app in the Claude Console, clicks **Publish app**, and clicks **Publish app** once more in the dialog box. Don't treat that as a submission. The app is live at the second click, and any eligible customer can link to it from then on, so wait until support is ready.

Remember too that Linked billing is part of the Claude Platform OAuth beta. It's prerelease software that might not be suitable for production use, and its behavior can change.

Thanks,
Tomas